Onboarding to the Markifact plugin, or getting guidance on its workflow, is handled by a dedicated component. The topics it covers are discovering and running marketing operations, selecting connections and accounts, and working with files. In the Claude marketplace plugin Google Search Console by Markifact, the component that serves this purpose is named `getting-started`.